An empty tool list, or an error while adding a connector in Claude Enterprise, is traced along the request's path through the MCP tunnel. Begin with the tunnel client's connection, and don't take the **Ready** label in claude.ai as evidence of it. Next, confirm that the tunnel appears under **Tunnels** in the same organization as the connector, and then that it has a certificate. The last two points concern the connector URL: its subdomain must match a route in every install, and it must carry the MCP server's path, for example `/mcp`. Research preview tunnels need release 3.0.0 or later for this procedure.